**How to turn on Smart Reports MCP**

Smart Reports MCP is a beta feature for eligible Claude Enterprise organizations. With it, admins can question Claude in an ordinary chat about their organization's use of Claude, then compare what Claude reports with data from their own connectors, a CRM being one example. Because the feature starts out off, setup is required, and it happens at two levels.

**Before starting.** Check the role of each intended user. Smart Reports MCP can be used by Owners, by admins, and by custom roles that have Analytics access.

**Step 1: the organization level.** An Owner turns on Smart Reports MCP at this path:

Organization settings > Organization > Capabilities > Analytics

This step comes first, and it is the Owner's to perform.

**Step 2: the personal level.** Each person who wants to use the feature then turns it on for themselves at this path:

Settings > Capabilities

These are the person's own settings, so the step is repeated by every user. Both paths contain the word "Capabilities", but the longer one sits in the organization's settings and the shorter one in an individual's.

**Afterward.** Usage data may not be there right away. Anthropic's changelog says that after Smart Reports MCP is turned on, it can take a few days for the organization's usage data to show.